**I'm new to Windows admin work. I've just excluded Claude Desktop from error reporting, but what about dumps Windows made before that? Where would they be?**

Windows can keep earlier Windows Error Reporting dumps of Claude Desktop on third-party (3P) on the device. One place to look is this folder:

```text
%ProgramData%\Microsoft\Windows\WER\ReportQueue
```

Inside it, delete the subfolders that have `Claude` or `claude.exe` in their names. These dumps are copies of the app's memory, made when it stopped responding or crashed, and they can hold conversation text or a credential. That path is an example location. If the `LocalDumps` registry key is set up on the device, Windows also saves crash dumps to the folder that the key specifies.